Data is a plugin listed in the Claude plugin marketplace at claude.com/marketplace/plugins/data. Its listing says that it transforms Claude into a data analyst collaborator. Four kinds of work are bundled in the one plugin: exploring datasets, writing optimized SQL for any dialect, building publication-quality visualizations and creating interactive dashboards. The listing summarizes it with the line "Write SQL, explore datasets, and generate insights faster."